**Recipe: assembling a Managed Agents user message from the inside out (Go SDK)**

The literal that carries a text instruction to a Claude Managed Agents session is deeply nested in the Anthropic Go SDK. Splitting it into named variables shows each layer. The recipe assumes a `client`, a `ctx` and an existing `session`; the calls are in the beta namespace `client.Beta`.

```go
text := &anthropic.BetaManagedAgentsTextBlockParam{Text: "Review the auth module"}

message := &anthropic.BetaManagedAgentsUserMessageEventParams{
    Content: []anthropic.BetaManagedAgentsUserMessageEventParamsContentUnion{{OfText: text}},
}

params := anthropic.BetaSessionEventSendParams{
    Events: []anthropic.BetaManagedAgentsEventParamsUnion{{OfUserMessage: message}},
}

stream := client.Beta.Sessions.Events.StreamEvents(ctx, session.ID, anthropic.BetaSessionEventStreamParams{})
defer stream.Close()

if _, err := client.Beta.Sessions.Events.Send(ctx, session.ID, params); err != nil {
    panic(err)
}
```

**Layer one, the text block.** `Text` takes a bare string literal with no `anthropic.String` wrapper. The `&` is there because the variant field that receives the block, `OfText`, holds a pointer.

**Layer two, the message.** `Content` is a slice of content unions, structs in which one `Of...` field picks the kind of content. `OfText` marks this one as text. The message is also built with `&`, since `OfUserMessage` expects a pointer as well.

**Layer three, the params.** `Events` is a slice of event unions, and setting `OfUserMessage` makes the entry a user message event.

**The call.** `Send` receives the context, `session.ID` and the params. It returns a result and an error; this recipe discards the result and checks the error.

**The order.** `StreamEvents` appears above `Send` on purpose. The SSE (server-sent events) stream delivers only events that happen after it opens, so swapping the two calls would lose the events that occur in between.